Event notifications for a ferry operator's Anthropic organization are supposed to be configured by script. The developer's admin login token handles members and invites, yet it can't touch the notification settings. That token is bound to a workspace named Timetables.

The organization webhooks endpoints (`/v1/organizations/webhooks`) of the Admin API can't be used with an `org:admin` OAuth token bound to any workspace other than the Default Workspace. Three credentials do work: an Admin API key, a token bound to the Default Workspace, or a token bound to no workspace.

For the last option, she logs in with the `ant` CLI under a new profile, passing `org:admin` as the only scope along with the base URL:

```bash
ant auth login --profile webhooks-admin --scope "org:admin" --base-url https://api.anthropic.com
unset ANTHROPIC_BASE_URL ANTHROPIC_API_KEY
export ANTHROPIC_AUTH_TOKEN=$(ant auth print-credentials --profile webhooks-admin --access-token)
```

The token is short-lived, so a 401 means running the export again.